# Review comments on a draft MCP Interest Group charter

An Interest Group (IG) in the Model Context Protocol (MCP) community facilitates discussion, while a Working Group (WG) produces deliverables. The draft lines below are checked against SEP-2149 (Final, created 2025-01-15, a record of the design as accepted), whose governance rules an individual charter cannot override.

> Notes are posted within a week of each meeting.

Change this. Every Lead, called a Facilitator in an IG, must ensure that notes are published within 48 hours. The same person schedules and facilitates regular meetings, sets agendas in collaboration with participants, and publishes them in advance.

> The group issues binding decisions on spec changes.

Remove this. IGs typically work by rough consensus and do not make binding decisions. They produce recommendations, problem statements and use cases.

> Observers may vote and add agenda items.

Those privileges belong to Participants, who can propose agenda items and join async votes. Observers get read access, meeting attendance and limited discussion participation. The other two levels are WG Member, a sustained contributor with demonstrated expertise who is counted for quorum in WGs only, and Lead/Facilitator, who sets the agenda, facilitates and escalates.

> We must appoint WG Members before launch.

This is optional. IGs primarily operate with Observers, Participants and Facilitators. An IG may adopt the WG Member tier if its work warrants formal decision-making, and it may then use the WG decision process for internal decisions.

> Proposals pass after three quiet days, and anyone can veto without explanation.

If the group uses that process, lazy consensus needs an announced deadline of 5 days minimum for minor items and 10 days for significant ones. Silence is consent and an unblocked proposal is accepted. A block comes from a WG Member, with a documented objection that proposes alternatives or clear resolution criteria.